**`mode` value `hosted` in `managedMcpServers[].oauth` (Claude Desktop)**

`hosted` is a value for `mode` in the `oauth` setting of a `managedMcpServers` entry, added in Claude Desktop v1.32885.1 on 2026-08-18. With it, the app signs in to that MCP (Model Context Protocol) server using an Anthropic-hosted client identity instead of a client you register yourself. Anthropic vouches for the client on each token request. The sign-in is pinned to the exact issuer URL or URLs that you list in `authorizationServer`. Two conditions apply: it requires the Claude.ai sign-in, and it is available only once the hosted signer is enabled for your organization.